**Our Compliance Access Key covers several linked organizations, and the local session list mixes them all. Did I miss a parameter?**

You didn't. In the Claude Enterprise Compliance API, `GET /v1/compliance/apps/sessions/local` (sessions on users' machines) returns metadata for every linked organization the key can read, and it offers neither an organization filter nor a user filter. Those filters exist on the remote session list, which covers sessions in the cloud. The local list narrows by time only, using `created_at.gte`, `created_at.gt`, `created_at.lt`, `created_at.lte`, and `updated_at.gte`. Each entry carries `organization_uuid` and `user.id`, so you can separate the rows in your own code. The list contains no transcript content, only session metadata.